**How long a Managed Agents transcript is kept**

The transcript of a Claude Managed Agents session (beta) stays stored until the developer deletes it, because sessions are stateful resources rather than one-off requests. For data retention, the feature is classified as not eligible for zero data retention, abbreviated ZDR. The only configuration excluded from that classification is self-hosted Managed Agents under Legacy ZDR.